Cybersecurity research and biology research are the two areas in which Anthropic describes one verification-gated model as its most capable. Researchers in either field cannot simply start sending it requests, because use depends on their organization being verified through an Anthropic verification program. The model labeled this way on Claude Platform is Claude Mythos 5.